The Compliance API has covered the new projects experience since November 30, 2026, in beta for Claude Enterprise organizations. Its project endpoints return such projects with `is_coordinated` set to `true` and with IDs that begin with `chan_`. Its remote session endpoints return the sessions of these projects. The remote session list also has a `project_ids[]` filter, which returns the sessions of the projects that you name and takes only IDs from the new projects experience.